Draft grant proposals for a community theater live in agent sessions that nobody has touched for days. The volunteer who maintains the system is about to return to an older version and worries that those drafts could disappear.

The risk comes from idle cleanup in self-hosted Claude Managed Agents, which deletes a session's `/workspace` files once the session has been idle for a set time. On release 0.17.x or earlier, and after any database restore, it can delete files that are still needed.

Turn idle cleanup off for every rollback. That includes a rollback planned as a simple redeploy of the old release, because a redeploy can end in a restore. Make the change in the old release's files and in the new release's files, so that cleanup stays off no matter which release starts.